Extended thinking and adaptive thinking are reached in different ways on Claude Mythos Preview through the Claude API. Getting adaptive mode takes no configuration, since it is the default for a request that omits `thinking`. Getting extended thinking takes an explicit request made of two parts: the `budget_tokens` field, and the value `"enabled"` for `thinking.type`.